**Q: We already have a partnership with the MCP server we connect to. Are we supposed to drop pre-registration for URL-style client IDs?**

SEP-991 does not ask you to. That Model Context Protocol (MCP) proposal, created 2025-07-07, says pre-registration (manually registering a client with a server) remains the optimal solution when a relationship already exists. Client ID Metadata Documents, where the client ID is an HTTPS URL pointing to JSON metadata, target the "no pre-existing relationship" case. In that case a user wants to connect a client to a server they discovered, the client developer has never heard of the server, the server operator has never heard of the client, and both need trust without prior coordination. SEP-991 is preserved as history, so confirm requirements in the current MCP specification.